**How to begin a Client View build with the Zoom plugin for Claude**

These steps use the Zoom plugin (`partner-built/zoom-plugin` in the `anthropics/knowledge-work-plugins` repository), which helps choose the right Zoom surface, shape implementations, debug failures, and route into the right Zoom references. They lead to Client View, the Zoom Meeting SDK option on the web that presents the classic Zoom Web Client look.

1. **Install the plugin.** Install the directory as a local Claude plugin. Its manifest is at `.claude-plugin/plugin.json`, and the bundled Zoom MCP connectors are defined in `.mcp.json`.

2. **Pick a workflow if one helps.** The `/start` slash workflow takes a Zoom app idea and routes it to the right product and build path, while `/build-zoom-meeting-app` builds an embedded or managed Zoom meeting flow.

3. **Check the tradeoffs of Client View.** The plugin's Client View (Basic) example says to use it when you want the classic Zoom Web Client look and you are OK with callback-style APIs and less UI customization.

4. **Start small.** Open `skills/meeting-sdk/web/examples/client-view-basic.md` in the Meeting SDK web skill. This example is a minimal "get it to join" shape for Client View, intended for developers who want the smallest possible starting point and plan to layer in more configuration afterward.

5. **Move to the full guide.** Once more than the minimal shape is needed, follow the example's pointer to `../client-view/SKILL.md`, which covers the full integration and its config knobs.